`ant beta:sessions connect` (ant CLI 1.32.0 or later) needs an interactive terminal whenever it runs without the `--web` flag, which would open the session viewer in a browser. That makes its terminal view unsuited to scripts that work with a Claude Managed Agents session. Scripts should use two other ant CLI commands instead: `ant beta:sessions:events stream` and `ant beta:sessions:events send`.